The most reliable way to identify a brand when adding it to QuickDesign's Spy Brands library is its numeric Facebook page ID, such as `258418472728406`. With that number, the request goes directly to the Meta API and the BFF backend never has to run its Playwright slug-resolve probe. A page URL in the form `https://facebook.com/<slug>`, `fb.com/<slug>` or `m.facebook.com/...` is the second choice, and a Meta Ad Library URL comes last and is best avoided for now. Only one of these goes to `quickdesign spy add` per call.